# True or false: checking assumptions about Claude Fable 5.2 and Claude Mythos 5.2

**"Claude Fable 5.2 costs more than Claude Fable 5."** False. A million input tokens cost $8 USD against $10 USD, a million output tokens $40 USD against $50 USD, and a million prompt cache read tokens $0.20 USD against $1 USD.

**"Claude Mythos 5.2 is also cheaper than its predecessor."** True. It charges $8 USD per million input tokens, $40 USD per million output tokens and $0.20 USD per million cache-read tokens. Claude Mythos 5 charges $10 USD, $50 USD and $1 USD for the same three.

**"Any organization can point its code at `claude-mythos-5-2`."** False. Claude Mythos 5.2 serves as the counterpart to Claude Fable 5.2 for organizations that passed one of Anthropic's verification programs, for instance the Cyber Verification Program. Verify your access before changing model IDs.

**"Effort can change midway through a Claude Fable 5.2 conversation while prompt cache hits continue."** True, with conditions. Effort controls how deeply the model thinks. Send the new level in a per-message effort `role: "system"` message and leave `output_config.effort` alone between requests. The feature is in beta, and your platform has to support it.

**"A stored Claude Fable 5.2 conversation replays identically from any account."** False. The API drops `thinking` blocks, the records of the model's reasoning, when a different account produced them. Replay through the originating account or an account linked to it.